With more than one screen, you might want the diff or terminal of a Claude Code session on one display and the rest of Claude Desktop on another. The Code tab supports this without interrupting Claude, which continues its work in the main window. Pop the pane out into a window of its own, then dock it back afterward.